`inline_agents` has one invalid combination in Claude Managed Agents (beta). Within a `multiagent_20261001` config, setting it to disabled on enabled `workflows` or `subagents` while `predefined_agents` is empty returns a 400 error. This fragment is rejected:

```json
"subagents": {
  "type": "enabled",
  "inline_agents": { "type": "disabled" },
  "predefined_agents": []
}
```

The setting is optional. When it is not specified, its value is enabled.